**`tool_removal`, cleared tool results, and timeouts on Claude Sonnet 5.6**

`tool_removal` blocks are what Messages API code uses to remove tools mid-conversation on Claude Sonnet 5.6. Migrations from any starting model include that step, along with a test of agents that clear tool results. A third universal step is to show progress and avoid timeouts. It applies if you stream thinking summaries, use LiteLLM, or have a client that waits for text.